**Why the Claude Cookbook RAG evaluation has one F1 value and many precision values**

No per-query F1 score exists in the retrieval evaluation of the Claude Cookbook guide on retrieval augmented generation (RAG). Each question gets its own precision (correct retrieved links over all retrieved links) and recall (correct retrieved links over all correct links), with 0 used when nothing was retrieved or no correct links are listed. Those values are averaged, and the harmonic mean of the two averages gives F1. The Python function responsible is `evaluate_retrieval`:

```python
f1 = (
    2 * (avg_precision * avg_recall) / (avg_precision + avg_recall)
    if (avg_precision + avg_recall) > 0
    else 0
)
```